The `/imessage:configure` skill in Claude Code's iMessage plugin recommends building an allowlist instead of using the `pairing` policy. Its reasoning is that the plugin reads the user's personal `chat.db`, and the user already knows the phone numbers and emails of the people they would allow, so no ID-capture problem exists to be solved. The skill says pairing has no upside here and one clear downside: every contact who texts the Mac gets an unsolicited auto-reply.